**I'd like to queue a report and a dataset as two goals when the session starts. If Claude Managed Agents dislikes one of them, does it just drop that one?**

It drops nothing: the entire create request fails with a 400. `initial_events`, the array that seeds a Managed Agents session at creation, accepts only one `user.define_outcome` event, which is the event that pairs a task with its grading rubric. Two or more of them reject the request as a whole. A second mistake gives the same result: a `user.define_outcome` in that array with no `rubric`. Before calling `sessions.create()`, confirm that the array holds at most one outcome event and that the event includes its rubric.